# MCP Tasks: Durable Handles for Long-Running Tool Calls

The Model Context Protocol (MCP) Tasks extension lets certain requests be augmented with tasks. A task is a durable state machine that carries the execution state of the request it augments. Rather than waiting for a final answer, a client polls the task and retrieves the result later. Every task is uniquely identified by a task ID that the server generates.

The extension is defined in SEP-2663, created on 2026-04-27. That proposal has reached Final status and is preserved as a historical record of the accepted design. Later protocol changes are not reflected in it, so the current MCP specification is the authority on requirements.

Tasks suit expensive computations and batch processing requests. They also map naturally onto external job APIs.

The extension's identifier is `io.modelcontextprotocol/tasks`. SEP-2663 defines no extension-specific settings, so an empty object, `{}`, under that key in a capabilities object is how support is indicated.

Only one method supports task-augmented execution in SEP-2663: `tools/call`. Future revisions may extend tasks to other request types, and implementations SHOULD be designed to accommodate them.

Operational metadata about the ongoing work lives in a `Task` object. Five fields are required:

- `taskId`, the stable identifier
- `status`, which is one of `"working"`, `"input_required"`, `"completed"`, `"cancelled"` or `"failed"`
- `createdAt`, an ISO 8601 timestamp
- `lastUpdatedAt`, also an ISO 8601 timestamp
- `ttlMs`, the time-to-live

The remaining two fields, `statusMessage` and `pollIntervalMs`, are optional.